Teach For America has a network of over 72,000 alumni. The organization works to ensure that every child has the foundation to learn, lead, and thrive. It is also the partner with which Anthropic developed AI Fluency for K-12 Educators, the Claude Academy course on using AI in teaching practice.